# Operating the self-hosted Agent Proxy: questions and answers

These answers cover running the self-hosted Agent Proxy for Claude Code. Every setting named is an environment variable that the proxy reads at startup.

**Where do the logs go?**
They go to standard error, unless `SELF_HOSTED_AGENT_PROXY_LOG_FILE` gives the absolute path of a file. The proxy then appends its log lines to that file.

**Will the proxy keep that file from growing?**
No. It applies no cap and no rotation. Rotate the file with an outside tool such as logrotate, and use `copytruncate`.

**Should production run at `debug`?**
No. `SELF_HOSTED_AGENT_PROXY_LOG_LEVEL` has two values, `info` and `debug`, and defaults to `info`. Reserve `debug` for the time you spend investigating a problem.

**How many connections does the proxy serve at once?**
The maximum is 1024. Setting `GOMEMLIMIT`, the memory limit for the proxy's runtime, can lower it, because each connection then requires 4 MiB of the limit. A limit of `1GiB` allows at most 256 connections, and `2GiB` allows 512. `GOMEMLIMIT` is unset by default.

**We updated the proxy and now see TLS failures. Which setting is relevant?**
Look at `SELF_HOSTED_AGENT_PROXY_DISABLE_STRONG_TLS`. It defaults to `false`. Setting it to `true` returns the proxy to the TLS key exchange that earlier proxy releases used, and this covers connections with hosts as well as with programs in sessions.

```bash
SELF_HOSTED_AGENT_PROXY_LOG_FILE=/var/log/agent-proxy/proxy.log
SELF_HOSTED_AGENT_PROXY_LOG_LEVEL=info
GOMEMLIMIT=2GiB
```